Upgrading the executor model without updating the advisor model can cause a 400 error in code that uses the advisor tool. This happens when the new executor is Claude Fable 5.2 or Claude Mythos 5.2 and the advisor is anything outside that pair. Just two advisors are valid for these executors: `claude-fable-5-2` and `claude-mythos-5-2`. Code migrating from Claude Fable 5.1 should set its advisor to one of those models when it changes the executor.